The BoldTrail plugin for Claude handles contact lookup and contact upkeep in a user's BoldTrail account. It can find contacts by name, status, tag or owning agent, and it can open a contact's full profile and timeline. It can also add new contacts, update contact details and add notes. Deleting contacts is not available through the plugin.